**How do I write a key combo like Ctrl+Shift+C in my Claude Code shortcuts file?**

Join the modifier keys and the key with a `+`. Claude Code reads custom shortcuts from `~/.claude/keybindings.json`, which the `/keybindings` command creates or opens. Each binding block names a context, such as `Chat` for the main input area, and maps keystrokes to actions. A keystroke can carry one modifier or several:

```text
ctrl+k          Ctrl + K
shift+tab       Shift + Tab
meta+p          Option + P on macOS, Alt + P elsewhere
ctrl+shift+c    Multiple modifiers
```

In a block, the keystroke is the JSON key and the action is the value. This one opens the external editor with Ctrl+E:

```json
{
  "bindings": [
    {
      "context": "Chat",
      "bindings": {
        "ctrl+e": "chat:externalEditor"
      }
    }
  ]
}
```